# Code review: a Python health check for customer-managed keys

This function inspects the parsed JSON from the Claude API's beta endpoint `GET /v1/organizations/providers/google/projects/{project_number}/data_controls`, which describes a project's keys and buckets for Claude on Google Cloud's Agent Platform. The `cmek` field is the customer-managed encryption key control.

```python
def key_works(controls, region):
    status = controls["cmek"]["status"][region]
    return status["error"] is None
```

**Disabled control.** `cmek` has type `disabled` (off, no keys) or `enabled` (a key for at least one region). Only the enabled shape has `status` and `external_key_ids`.

**Missing regions.** A region that the organization is not offered may have no `status` entry, and `external_key_ids` omits regions without a key, so indexing can raise `KeyError`.

**Suspended regions.** When Anthropic has withdrawn or paused its approval of customer-managed keys for the project, the status is `suspended` and the region does not apply the control. That shape carries no `error` field.

**A false guarantee.** For an `active` region, `error` holds the reason Google Cloud KMS refused the region's latest use of the key. `null` only means there is no refusal to report; it does not show that the key works. Report `last_checked_at`, the time of the last successful KMS answer for the key (`null` if there is none), and `validated_at`, the time the status last turned `active`.

```python
def key_report(controls, region):
    cmek = controls["cmek"]
    if cmek["type"] != "enabled":
        return {"state": "disabled"}
    status = cmek["status"].get(region)
    if status is None:
        return {"state": "no entry"}
    report = {"state": status["type"], "error": status.get("error")}
    if status["type"] == "active":
        report["last_checked_at"] = status["last_checked_at"]
        report["validated_at"] = status["validated_at"]
    return report
```